**I assume I have to build every group by hand in the admin console before I can use group-based Claude Code settings. Is that right?**

Not necessarily. For group-based Claude Code settings on Claude Enterprise plans, which let Owners give each group of members its own server-managed settings, groups can come from either of two places. They can come from your organization's identity provider through SCIM, the protocol that syncs groups from that provider, or you can create them yourself in the admin console. An organization whose identity provider already supplies groups over SCIM can use those groups, and creating groups manually in the admin console is the other route.